Long-running sessions are normal at a translation agency's project portal, where a client may return days later and continue the same conversation with an agent. A developer there worries that a session reviewed on Monday and extended on Wednesday will never be looked at again. He considers forcing every follow-up into a fresh session so that it counts as new.

That workaround isn't needed with risk detection in self-hosted Claude Managed Agents. Risk detection's daily check reviews changed sessions as well as new ones, counting from the last check. A session that changed on Wednesday is within the scope of the next daily check, even though it existed before. This also affects cost: usage includes changed sessions, and each review is a call to Claude Haiku 5.5 that the server's inference provider bills.